Customers of a camera shop's advice bot keep asking about gear announced in August 2026. The developer chose Claude Fable 5.2 on the theory that the priciest model would also be the most current.

Price and recency do not line up here. A reliable knowledge cutoff is the date through which a model's knowledge is most extensive and reliable. For Claude Fable 5.2 that date is June 2026, which is also its training data cutoff. Claude Opus 5.6 and Claude Sonnet 5.6 both have a reliable knowledge cutoff of October 2026, and both are cheaper: $4 / $20 and $2 / $10 per million input / output tokens, against $8 / $40 for Fable 5.2.

August 2026 falls after Fable 5.2's cutoff and before that of the other two, so Opus 5.6 or Sonnet 5.6 fits these questions better.